**After changing the MCP Inspector's webhook public address**

Subscriptions to MCP Events that already exist are not moved when you change the webhook public address in the MCP Inspector web client, and the fix is to unsubscribe and then resubscribe. If the Events subscribe form reads **Set a public address…**, no address has been configured yet. Set one with `--webhook-public-address`, `MCP_WEBHOOK_PUBLIC_ADDRESS` or **Client Settings → Webhook receiver (Events)**, and the form offers a control that enters the callback for you: **Use the Inspector's receiver**.